**Lab: predict the `sub` claim before writing a Claude federation rule**

*Goal.* Learn what a GitHub Actions identity token says about its run. Workload Identity Federation (WIF) exchanges this token for a short-lived Claude API access token, and an Anthropic federation rule matches its claims to decide which runs can authenticate.

*Step 1: opt in.* A job receives an identity token only when it explicitly requests one, so add this block at the workflow level or on the job:

```yaml
permissions:
  id-token: write
  contents: read
```

*Step 2: fetch.* The runner supplies both `ACTIONS_ID_TOKEN_REQUEST_URL` and `ACTIONS_ID_TOKEN_REQUEST_TOKEN` inside the job. Run this in a shell step:

```bash
curl -sS -H "Authorization: Bearer $ACTIONS_ID_TOKEN_REQUEST_TOKEN" \
  "$ACTIONS_ID_TOKEN_REQUEST_URL&audience=https://api.anthropic.com" \
  | jq -r .value > /tmp/gha-jwt
```

*Step 3: study a known result.* For a push to `main`, the decoded JSON Web Token carries these claims:

```json
{
  "iss": "https://token.actions.githubusercontent.com",
  "sub": "repo:your-org/your-repo:ref:refs/heads/main",
  "aud": "https://api.anthropic.com",
  "repository": "your-org/your-repo",
  "repository_owner": "your-org",
  "ref": "refs/heads/main",
  "sha": "abc123...",
  "workflow": "CI",
  "actor": "octocat",
  "event_name": "push"
}
```

*Step 4: predict.* Write down `sub` for three other runs in the same repository: a push to a branch called `release`, a pull-request run, and a deployment gated by an environment called `staging`.

*Answers.* Branch pushes follow `repo:<owner>/<repo>:ref:refs/heads/<branch>`, so the first is `repo:your-org/your-repo:ref:refs/heads/release`. Pull-request runs follow `repo:<owner>/<repo>:pull_request`, which gives `repo:your-org/your-repo:pull_request`. Environment-gated deployments follow `repo:<owner>/<repo>:environment:<name>`, which gives `repo:your-org/your-repo:environment:staging`. The repository portion stays fixed across all three, and only the trailing segment changes with the event.